**Did anyone at Anthropic spell out what Claude does for Millennium's risk managers and what the goal is?**

Peter Nolan, Head of Asset and Wealth Management at Anthropic, did so in the August 6, 2026 announcement of Millennium's digital risk analyst. He said: "Claude can reason through risk positions, explain daily changes, and carry what it learned into the next question." On the goal, Nolan said Millennium's risk managers will use frontier intelligence to deliver automated recommendations, with the aim of saving valuable time. He stated the time savings as a goal, not as a measured result.